**The Permissions page for M365 MCP Server for Claude**

In the Entra admin center, the **Permissions** page of **M365 MCP Server for Claude**, one of the two apps used by Claude's Microsoft 365 connector, lists the permissions the tenant has already approved. The tenant is the organization in Microsoft Entra. A permission that the connector needs but the tenant hasn't approved is absent from this page. A Global Administrator can still select **Grant admin consent** there to approve every permission the connector requests.